**Q: I gave Claude Science write access to my data folder on the cluster, yet the Slurm batch job can't modify anything in it. Bug?**

That is expected behavior. On a Linux machine connected with remote control (the **Add compute** command), you can let code change files in two ways: set **File access** to **Read and write** for every chat on the machine, or allow one folder for one chat. Neither choice extends to Slurm batch jobs that run in the sandbox, the layer that limits which files and sites code can reach. Those jobs can still only read the folders, whichever level of access you allowed.